`user_deleted` is the `type` value that the Admin API sends back after `DELETE /v1/organizations/users/{user_id}` succeeds for a Claude Enterprise member:

```json
{
  "type": "user_deleted",
  "id": "user_01AbCdEfGhIjKlMnOpQrSt"
}
```

Any purchased seat the person occupied returns to the organization's pool. The call needs `write:members` and cannot remove holders of an administrative role. If the identity provider manages membership through SCIM, expect a 400 instead of this object; the member can then be removed only in the identity provider.